**What does "fine-grained tool streaming" actually buy me? I already stream my Claude requests.**

It lowers latency on tool inputs. When Claude calls a tool during a streamed Messages API response, the tool's input is JSON, delivered through `input_json_delta` deltas that carry `partial_json` fragments. Fine-grained tool streaming on Claude Platform streams that tool input JSON without server-side buffering, meaning the server doesn't hold it back before sending. It's the feature to reach for when the delay before tool arguments reach your application matters, for example in a coding agent whose tool input is a long file body.